**The action line (QuickDesign narrative-arc reference)**

An action line, in the narrative-arc reference of the QuickDesign skill (anthropics/claude-plugins-community repository), is the part of a segment's prompt that prescribes what happens on screen. Each segment's prompt in a multi-segment video has ONE such line. It names the beat, meaning the segment's story moment, and it must be concrete enough that the video model Seedance can render it; the QuickDesign CLI's README lists Seedance 2.0 among its video models. The reference adds that timestamps help, and its example is "around the third second she lowers her hand…".